The Messages API and the Message Batches API treat invalid thinking blocks differently by default on Claude Fable 5.2. The model uses preserved thinking, under which a change to the system prompt, the tools, or an earlier message between requests invalidates every thinking block positioned after the change. Given such a request, the Messages API rejects it. The Message Batches API instead drops the invalid blocks. Harness code that rewrites earlier turns therefore needs review before a move to Claude Fable 5.2.